**To attach a file to a web form, should Claude click the "Choose file" button and work through the OS dialog?**

There is a more reliable route. The browser use tool (`browser_toolset_20260801`) has a `file_upload` member that sets files directly on an `<input type="file">` element, with no native file chooser involved. It is disabled by default, so enable it with `"configs": {"file_upload": {"enabled": true}}`.

The `target` has to be an element reference, like the `ref_12` style tags that `read_page` and `find` return, written as `{"type": "ref", "ref": "ref_12"}`. A coordinate won't do, because the call needs the element's identity. The files themselves are given as `paths`, `document_ids`, or both, and at least one of the two is required.